**Waiting on the client versus done with the turn**

Two different situations make a Claude Managed Agents session idle. In one, the next move is the client's and the turn will carry on afterwards. In the other, the client can stop reading. Both arrive as the same event type, `session.status_idle`, and the stop reason separates them: `requires_action` marks the waiting case, and anything else marks the case where breaking is fine.

```python
if event.type == "session.status_idle":
    waiting_on_client = event.stop_reason.type == "requires_action"
    if waiting_on_client:
        continue  # keep streaming
    break
```

This Python fragment belongs inside the `for event in stream:` loop.